**Keeping regular sign-ins away from issuer setup**

A token from a user's ordinary sign-in to a Claude connector must not work for registering a trusted issuer. If it is sent as the bearer token in a request like this one, the server refuses it:

```http
PUT /ema/trusted-issuer HTTP/1.1
Host: auth.example.com
```

That URL is the setup endpoint, which the server names in `ema_setup_endpoint`. An ordinary sign-in also can't be granted the setup scope, `ema_issuer:manage`. Developers test both refusals before launching express admin setup for Enterprise Managed Auth, available on Claude Team and Enterprise plans.